**`CLAUDE.md` and the Claude Code GitHub Action**

`CLAUDE.md` is a file that you create in the repository root to set project standards. It can define code style guidelines, review criteria, project-specific rules, and preferred patterns. In the Claude Code GitHub Action, which runs Claude Code inside your repository's workflows, Claude follows these guidelines when it creates pull requests and when it responds to requests.